**Who can see an async call's reference**

An async call's reference, the short label that the Claude API's added text attaches to each call handled with async tools, is meant for Claude's use but isn't confined to tool results. Claude can mention it in a response or in its thinking. From there, anyone with access to that content can read it, including the application's users. For that reason a developer shouldn't treat the reference as evidence: it doesn't prove that a result is real.